Nothing in a raw database dump hides what was said in past sessions of self-hosted Claude Managed Agents: the whole history is there in plain text. For that reason, the pre-upgrade backup gets encrypted on its way to disk. The tool for the job is `age` (1.4.0 or later), and it needs a backup key. Operators without one create it in two steps, private key first and public key second, using `age-keygen`:

```bash
age-keygen -o cma-backup.agekey
age-keygen -y cma-backup.agekey > cma-backup.agepub
```